The `model` parameter of the beta Update Agent endpoint for Claude Managed Agents on Amazon Bedrock identifies the model that the agent uses. Amazon Bedrock takes an inference profile ID here, which is a model identifier that begins with a geography prefix, such as `us.anthropic.claude-sonnet-5-5`. The prefix, such as `us.`, `eu.` or `global.`, decides where the model runs. The ID may be sent as a plain string or as `id` in an object:

```json
{"model": "us.anthropic.claude-sonnet-5-5"}
```

```json
{"model": {"id": "us.anthropic.claude-sonnet-5-5"}}
```